Priya keeps the books for a three-person wedding videography business. Her colleague wants to run hours of ceremony footage through a Claude add-on to pull out highlights, and Priya asks what the work will draw on and whether it is free.

The add-on is VideoDB, a plugin in the Claude marketplace for video editing, transcripts, clips, highlights and video search. Its listing states the cost model in one line: "Processing and GPU sandbox compute use account credits."

Two kinds of work therefore consume credits. The first is processing. The second is GPU sandbox compute, meaning computation run on graphics processors in a sandboxed environment. For Priya's planning, running the ceremony footage through VideoDB counts as work that spends account credits.